Marcus runs the web team at an outdoor gear retailer. Claude drafts product descriptions in his app, and every afternoon he reads each one against a checklist: length, required materials, house tone. He wants that check to be part of the feature itself.

The evaluator-optimizer, a common workflow pattern for applications built with Claude, matches his setup. It has two roles. The Producer takes input and creates output, which here means turning product data into a description. The Grader evaluates that output against criteria, which here are the items on his checklist. Marcus can write one step that asks Claude to produce the draft and a second step that asks Claude to grade it. When the Grader rejects a draft, its feedback returns to the Producer for improvement, and the cycle runs until the Grader accepts.